An LLM judge is a second model that checks an answer in an eval (a test that models take) and decides whether it's right. It handles free-text fields, where an exact comparison in code breaks down. Claude Academy's example eval for Meridian, a fictional engineering consultancy, extracts a `top_risk` sentence from each monthly project report, and that field goes to the judge because code can't tell whether two different sentences name the same risk. One exception applies: when a report names no risk, the expected value is `null`, which code can check with an exact match.